**Students and teachers compared: two uses of the Quizlet plugin for Claude**

The Quizlet listing in the Claude marketplace addresses two audiences, people who are studying and people who are teaching a class. Both begin the same way. The plugin takes a prompt, a file or a set of notes and makes flashcards from it right inside Claude, and by the listing's account the user only has to request a set on some topic while Quizlet takes care of the remaining work. The two uses differ in what happens to the cards afterward.

| | Student | Teacher |
|---|---|---|
| Situation named in the listing | Cramming for an exam, or a quick review between classes | Teaching a class |
| First use of the cards | Review them within Claude | Review the generated flashcards |
| Further option | Open the full set in Quizlet for different study modes | Turn them into a free activity for class or home |

A student's review is the studying itself. It can take place in Claude, and opening the complete set in Quizlet is the alternative when other study modes are wanted.

A teacher's review comes ahead of a further step, in which the flashcards become an activity. The listing makes three claims about that activity: it costs nothing, it suits either in-class or at-home use, and it can be created in seconds.